The pia-generation skill, which drafts Privacy Impact Assessments in Anthropic's claude-for-legal privacy-legal plugin, addresses sectoral regimes such as HIPAA, GLBA, COPPA and FERPA. For these, Claude is told to research any regime-specific basis or disclosure rules. The skill adds two standing instructions for its legal-basis checks: verify currency, because statutory definitions and bases are amended often, and flag uncertainty for attorney verification.